**Q: With `AnthropicVertex`, do I have to set the attribution header manually, or should I push `user_profile_id` into the JSON through `extra_body`?**

Neither. On Claude Models on Google Cloud (Google managed), update to the latest version of the `AnthropicVertex` SDK client and hand the end customer's ID to its user profile argument. The client turns that into the `anthropic-user-profile-id` header on the outgoing request.

The body is the wrong place on this platform; the header is where the ID belongs. Send IDs only from Google Cloud projects you have linked to the organization that creates your user profiles, and only IDs of profiles you created, because a successful response here doesn't confirm that the ID matches one of yours.